**Exporting Salesforce rows as paginated CSV**

Large exports from Salesforce arrive as CSV and are paginated through the `Sforce-Locator` header. The download call is `GET /jobs/query/{jobId}/results`, which accepts `locator` and `maxRecords` parameters. Status is checked beforehand by polling `GET /jobs/query/{jobId}`. The job itself begins with `POST /jobs/query`, whose body sets `operation` to `"query"` or `"queryAll"` and puts the statement in `query`:

```
{operation:"query"|"queryAll", query:"SELECT ..."}
```

The Salesforce plugin in Anthropic's claude-tag-plugins repository documents this sequence as a Bulk API 2.0 query job.